A charity that wants AI help with planning grants, writing to donors, evaluating its programs, visualizing data for reports, preparing an AI policy template or surveying its research landscape is the intended user of Claude for nonprofits. This Anthropic offering serves mission-driven organizations, and it brings Claude together with three kinds of tools: donor management platforms, databases for foundation research, and collaboration tools.